**Setting permissions on a plugin's MCP server without launch details**

When a plugin already supplies an MCP server, an administrator may need only to control its tools, not to describe how it starts. Claude Desktop v2.110.0 (2026-09-15) supported that case for third-party (3P) deployments: tool permissions could be defined while the launch declaration was omitted. To do so, the `managedMcpServers` entry for that server specifies `transport: "policy-only"`.